Rosa runs marketing for a small skincare brand and has been handed the Snapchat account on top of her other channels. She wants help in Claude across the whole job, from deciding what to run to checking that tracking works and reading the results.

The Claude marketplace on claude.com lists a plugin for this work, Snapchat Ads – Automations.app. It offers 12 Snapchat Ads skills, covering campaign planning, vertical creative, targeting, pacing, Snap Pixel and Conversions API QA, reporting, testing, and optimization. That range matches Rosa's list: planning and vertical creative for the start of a campaign, QA of the Snap Pixel and Conversions API for her tracking question, and reporting, testing and optimization once ads are live. To get it, she opens the Snapchat Ads – Automations.app listing in the marketplace and selects "Add to Claude", which opens in a new tab.